**What does a wiring probe look like in practice?**

*I keep hearing "probe the mechanism" before tuning a Claude agent against an eval. Concretely, what do I run?*

A wiring probe is a one-off test that the thing your score depends on takes effect end-to-end. `/claude-api hillclimb` gives two concrete forms.

For something the agent stores, such as a memory store, write a value and then read it back. The read must go through the same path the eval uses, since that is the path the score depends on.

For a tool the agent should call, look at the agent's tool list and confirm that the tool actually appears there.

Do this before round 1 and before trusting any score, especially one suggesting the mechanism does nothing.